**Does Local Falcon have anything that watches for someone messing with my Google business listing? And does that work from Claude?**

Yes, the feature is called Falcon Guard. It is the part of Local Falcon that monitors Google Business Profiles for unwanted changes, and the Local Falcon MCP server in the Claude marketplace exposes it through six tools. Four manage the protection itself:

```
addLocationsToFalconGuard
pauseFalconGuardProtection
resumeFalconGuardProtection
removeFalconGuardProtection
```

Two more handle Falcon Guard's reports:

```
listLocalFalconGuardReports
getLocalFalconGuardReport
```

Pausing and removing protection are distinct tools, and pausing has a matching resume tool.